A "Token expired" error that appears immediately after an app obtains a Zoom token is one of the debugging symptoms in the Zoom plugin's OAuth token lifecycle guide. Zoom access tokens last 1 hour, and the guide attributes this instant expiry to an incorrect server clock. Its solution is to sync the server's time, for example:

```bash
# Sync server time
sudo ntpdate -s time.nist.gov
```